A library's renewal assistant has Claude click through a catalog website. In one turn Claude asked to click a field, type a title and take a screenshot. The developer's hand-written loop ran all three but sent back only the screenshot, and the next request was rejected.

With the Claude API's browser use tool (`browser_toolset_20260801`), where the application runs the browser and executes Claude's calls, every call needs an answer. An application that handles the calls itself follows these steps:

1. Run the turn's `tool_use` calls in order.
2. Build one `tool_result` block per call.
3. Echo `"toolset_name": "browser"` on each of those results.
4. Send the results in the next `user` message.

For this turn the loop owes three results, for `left_click`, `type` and `screenshot`. Leaving any call unanswered gets the next request rejected.